`zoomSdk.runRenderingContext` and `zoomSdk.clearRenderingContext` are the two calls that turn Layers mode on and off in a Zoom App, according to the in-meeting apps guide in the partner-built Zoom plugin (anthropics/knowledge-work-plugins). Layers mode is the immersive view provided by Zoom's Layers API. The first call takes `{ view: 'immersive' }` and starts it, while the second takes no arguments and stops it. Both are awaited.

```javascript
// Start Layers mode
await zoomSdk.runRenderingContext({
  view: 'immersive'
});

// Stop Layers mode
async function exitLayers() {
  await zoomSdk.clearRenderingContext();
}
```